**Updated Claude Code, but the version is still too old**

A user updates Claude Code, starts a new session, and the API still answers with a 400 saying a newer version is required. This can happen when the newest stable release is itself under the required minimum. Switching to the latest channel and updating a second time gets past that ceiling. Where managed settings pin the channel or version for the organization, the change has to come from an admin. The ceiling exists because `claude update` stops at the newest stable release for installations on the stable release channel.